Dmitri, a data engineer, has written a small tool server that runs on his own laptop and queries a test database. A colleague told him where to register it in Claude's desktop app, but the page she named isn't in his settings.

He is adding a local MCP server. In Claude Desktop on third-party (3P), the usual place is **Settings > Developer**. When that page is missing, there is a second path:

1. Go to **Settings > Desktop app**.
2. Click **Manage** next to **Extensions**.
3. Scroll to **Local MCP servers**.

Both paths work only while the administrator allows it. With `isLocalDevMcpEnabled` set to `false` in the managed configuration, users can't add local MCP servers in Settings; the key defaults to `true`. A server that Dmitri adds applies only to that device.